**How would you lay out one Claude Code plugin command that creates, reads, updates and deletes items through an MCP server?**

Use the CRUD (create, read, update, delete) pattern from the tool-usage guide in the mcp-integration skill of Anthropic's plugin-dev toolkit. It pre-allows the four MCP (Model Context Protocol) tools in the command's `allowed-tools` frontmatter and gives each operation its own section. The delete step asks for confirmation first.

```markdown
---
allowed-tools: [
  "mcp__plugin_api_server__create_item",
  "mcp__plugin_api_server__read_item",
  "mcp__plugin_api_server__update_item",
  "mcp__plugin_api_server__delete_item"
]
---

# Item Management

## Create
Use create_item with required fields...

## Read
Use read_item with item ID...

## Update
Use update_item with item ID and changes...

## Delete
Use delete_item with item ID (ask for confirmation first)...
```